Ravi runs platform tooling and wants coding sessions to talk to the company's package mirror and Git host rather than the wider internet. After listing both hosts, he sees Claude fetch a page from a site that isn't listed.

The Claude Desktop on 3P key for a host list is `allowedEgressHosts`. In Code sessions it is applied as managed policy and produces three things: a network sandbox restricted to the listed hosts, `allowManagedDomainsOnly`, and `WebFetch` allow rules for the same hosts. Those `WebFetch` rules don't block other hosts, which fits what Ravi saw. Entries that are objects can apply differently.

The network sandbox doesn't run on every device. Even where it runs, hooks, local MCP servers, mods and other processes run outside it. A separately deployed Claude Code policy can also replace the policy.